**Q: Our scheduled agent may have leaked a key. Google Cloud access is revoked. What now?**

Revoking it stopped nothing. For Claude Managed Agents (beta) on Claude Models on Google Cloud (Anthropic managed), follow this order:

1. Send `user.interrupt` alone.
2. Pause the deployment to block new scheduled runs, or archive it to end the schedule permanently.
3. Rotate the possibly exposed key at the service that issued it.
4. If workflow runs are open, send a `user.message` asking the agent to stop them, since interrupts end no run.
5. Wait for `idle`. Running sessions can't be archived or deleted.
6. Archive the session to keep its history, or delete it once that's unneeded.

The interrupt won't reverse anything already done or sent.